The `hiring-review` skill in Anthropic's employment-legal plugin (claude-for-legal repository) has Claude look up the hire's state or country in the jurisdiction table of the plugin's CLAUDE.md configuration file. If the place is missing, it is a new jurisdiction, and Claude is told to raise this flag: "First hire in [state]. The jurisdiction table doesn't cover this. Research needed before offer goes out."